**Record the pause reason before resuming**

Knowing why a turn paused helps later if its continuation is refused. A refused continuation gets no automatic switch to a fallback model, even though the request uses server-side fallback, so recovery is up to the client. The usual remedy is to begin the turn again. For one kind of pause, a retry on another model might be open as an alternative, though it isn't guaranteed. In the Claude API's Resumable Messages beta, that pause is `pause_turn`.